**Setup steps for the Claude Agent SDK Hello World example**

The Hello World TypeScript example for the Claude Agent SDK has two setup steps. First, the Anthropic API key is set as an environment variable. Second, the required directory structure is created.

```bash
export ANTHROPIC_API_KEY="your-api-key"
mkdir -p agent/custom_scripts
```

The `agent` directory serves as the working directory for the Claude agent. Inside it, `custom_scripts` is the only place where JavaScript and TypeScript files may be written. A hook in the example, meaning a function that intercepts tool usage, enforces that rule.